**Name collisions when installing with `--marketplace`**

Claude Code won't overwrite a marketplace (plugin catalog) you've already added just because an install names a new source. Suppose you install a plugin with `--marketplace <source>`, from either a session or your shell, and the catalog at that source uses a name already registered from somewhere else. The earlier marketplace stays as it is and the plugin install doesn't happen. You see `Marketplace "<name>" is already added from a different source`.